The compiler rejects a line in a museum gift-shop chatbot. Its author wrote the Claude request the usual Rust way, as a type name followed by braces and a list of fields, hoping to slip in an instruction about tone.

Struct literals don't compile for the types in Anthropic's Rust SDK (in beta). Every optional field instead has a setter method with the field's own name, so the system prompt is set with `system`:

```rust
let params = MessageCreateParams::new(
    "claude-opus-5-6",
    [MessageParam::user("Do you sell dinosaur posters?")],
    16000,
);
let params = params.system("Be brief.");
```

Types that have several required fields offer another pair of methods: start with `builder()`, supply the fields, and finish with `build()`.